**List Credentials on Google Cloud (Anthropic managed)**

List Credentials, the beta endpoint for listing the credentials in a vault, is called on Google Cloud (Anthropic managed) through `claude.googleapis.com`. The URL names the project, the `global` location and the workspace, then continues with `/invoke/v1/vaults/$VAULT_ID/credentials`. Authentication uses a bearer token printed by `gcloud auth application-default print-access-token`, and the version and beta headers are sent too.

```bash
curl https://claude.googleapis.com/v1/projects/$ANTHROPIC_GOOGLE_CLOUD_PROJECT/locations/global/workspaces/$ANTHROPIC_GOOGLE_CLOUD_WORKSPACE_ID/invoke/v1/vaults/$VAULT_ID/credentials \
    -H 'anthropic-version: 2026-10-21' \
    -H 'anthropic-beta: managed-agents-2026-04-01' \
    -H "Authorization: Bearer $(gcloud auth application-default print-access-token)"
```